Should a real estate listing assistant email the broker, try again later, or do nothing when access to the broker's calendar looks broken? Its developer needs a rule for choosing among the three.

The `mcp_oauth_validate` call in Claude Managed Agents (beta, header `managed-agents-2026-04-01`) checks an `mcp_oauth` credential stored in a vault and returns a top-level `status` that maps onto those choices. In Python:

```python
validation = client.beta.vaults.credentials.mcp_oauth_validate(
    credential.id,
    vault_id=vault.id,
)
if validation.status == "invalid":
    print("Ask the broker to re-authorize")
elif validation.status == "unknown":
    print("Wait and retry")
```

`valid` says the token works, and no action is needed. `invalid` says the grant is gone or the OAuth server rejected the refresh with a 4xx, so the end user has to re-authorize. `unknown` covers transient trouble, namely a 5xx, a 429 or a network failure. A rate-limited 429 therefore calls for a retry, not an email.